**The `bedrock` provider and its region**

`bedrock` is the `inference.provider` value that directs a self-hosted Claude Managed Agents server to Amazon Bedrock. It goes in the server's settings file together with a region:

```yaml
inference:
  provider: bedrock
  region: us-east-1
```

For signing, the server takes whatever the AWS SDK's default credential chain locates on the host. A task role or a pod identity can serve, and on a workstation so can `AWS_PROFILE` or `AWS_ACCESS_KEY_ID`.